**Where vertical presentation extensions keep their code**

The vertical presentation extensions in anthropics/commerce-agents are seven UI components added for travel, telecom and entertainment on top of the built-in ones. Each keeps its types and its card in its own vertical, and nothing is added to a core package. The travel extension `examples/travel/api/itinerary.py`, for instance, has its types and card in the travel vertical, and the same holds for `examples/telecom/api/plan_mix.py` in telecom.